Claude for PowerPoint, Anthropic's add-in that brings Claude into Microsoft PowerPoint, can be deployed through a third-party platform. When an organization routes its AI traffic through Amazon Bedrock, Google Cloud Vertex AI, Microsoft Foundry, or an LLM gateway, the organization's admin can roll out the add-in without individual Claude accounts. In that setup, the models offered in the add-in come from the platform and the admin's configuration.